**Q: Why does the corporate-legal plugin care whether I'm a lawyer? What does my answer change?**

One direct effect is the header on your documents. In Anthropic's corporate-legal plugin, the role you give during the cold-start interview feeds the work-product header on every memo, consent, minutes draft and diligence memo. Outputs for lawyers carry the privilege header. Outputs for non-lawyers carry a "research notes, review with counsel" header instead. The cold-start-interview skill states this in the question itself, so you see the consequence before choosing, and it says the opening questions "shape how the plugin works, not what it can do."